A language-tutoring app uses a small model to mark student essays, and the model plainly struggles: its eval scores are poor on anything beyond simple grammar. The developer is thinking of letting it get guidance from a stronger Claude model.

Multi-model designs are usually the wrong answer in an eval-driven Claude cost search, yet a genuinely weak executor is one of the documented exceptions worth a task-shape preflight. The executor is the model doing the work, and an advisor is a model that guides it. Advisors pay below the lead's tier, with a floor, so the benefit does not extend to arbitrarily weak executors.

The developer should test the pairing on the essay eval and compare it with the single-model frontier of model and effort combinations. It stays a candidate only if it beats what adjusting effort on one model already delivers.